**`error_count` and `files_past_cutoff` in Claude Code's `retention_sweep` event**

`error_count` and `files_past_cutoff` are counters on `retention_sweep`, the OpenTelemetry event for Claude Code's sweep of local data past the retention period. An `error_count` above zero means the sweep hit errors while it listed or deleted files, so data past the period can remain. A `files_past_cutoff` above zero has two possible causes: the sweep failed to delete files past the period, or it found stale synced skills and plugins folders. Read the second counter together with the first. Both arrive as strings and need a cast to numbers.